A Python developer building a lab-notebook assistant guards its saved notes with a single test: the requested location must begin with the notes folder's name. A reviewer points out that `/memories/../../secrets.env` passes.

The notes use the Claude API's memory tool, whose file operations under `/memories` run in her own handler. The prefix check is a good start against path traversal, meaning paths that escape the memory directory. She should also resolve each path to its canonical form and verify that it stays inside. Python's built-in `pathlib.Path.resolve()` and `relative_to()` handle that:

```python
from pathlib import Path

ROOT = Path("/srv/notebook/memory").resolve()

def safe_path(path):
    if path != "/memories" and not path.startswith("/memories/"):
        raise ValueError("Path must be under /memories")
    resolved = (ROOT / path[len("/memories"):].lstrip("/")).resolve()
    resolved.relative_to(ROOT)
    return resolved
```

The `relative_to()` call raises an error when the resolved path lies outside `ROOT`. In other languages, she would reach for the built-in path security utilities there.